**Questions and answers: adopting `auto` in Claude Managed Agents from a typed SDK**

*What does `auto` do?*
It is a permission policy under which the Managed Agents server evaluates each tool call and then runs it, denies it, or pauses for your approval.

*Where may I set it?*
Any place that takes a `permission_policy`. That covers the `default_config` of a toolset, one `configs` entry for a single tool, both the agent toolset and an `mcp_toolset`, and custom tools.

*My Java build cannot find the policy class. Why?*
The type exists from Java SDK 2.63.0, where you write `.permissionPolicy(BetaManagedAgentsAutoPolicy.builder().build())`. If you are on an older release, upgrade, or construct the request through cURL or `ant`.

*What are the equivalents elsewhere?*
C# 12.48.0 and later use `PermissionPolicy = new BetaManagedAgentsAutoPolicy()`. PHP 0.48.0 and later use `permissionPolicy: BetaManagedAgentsAutoPolicy::with()`. Go 1.72.0 and later set `OfAuto: &anthropic.BetaManagedAgentsAutoPolicyParam{}` in the `PermissionPolicy` union.

*Can my messages tell the server to approve something?*
They cannot command it, since the evaluation treats session content as something to assess. What you post in `user.message` events or in a `user.define_outcome` description does count as your intent, and it may result in a call being allowed that would otherwise have been denied. Certain calls remain high-risk whatever the intent.

*If the server denies a high-risk call, can I approve it afterward?*
No. The agent gets an error tool result and the session carries on. A `user.tool_confirmation` aimed at that event fails with a 400, because its `evaluated_permission` is not `"ask"`.